**Checking the scan of a version that is not yet served**

When a Claude Enterprise plugin has a version held back pending content scanning, looking up the plugin will not show that version's progress. The scan result attached to the plugin belongs to whichever version members are currently served, so a `pass` there does not describe the held one. Each version has its own `content_scan`, and the held version is usually the newest, the one `latest_version_id` points to. The Plugins API call that returns it is `GET /v1/organizations/plugins/{plugin_id}/versions/{version}`.